**What has to be in a campaign draft from the commerce-agents merchant agent? Does it configure the targeting too?**

Every draft needs two things, according to the marketing-campaigns skill in anthropics/commerce-agents: one audience intent, describing who the campaign is for, and one measurable that it is meant to move. Claude is told to pass them to the `stage_campaign` tool as the audience and the objective.

Targeting is not configured by the draft. The targeting settings live in the host's system, the one belonging to the deployment that runs the agent. For that reason the skill has Claude write audience and placement as intent and tells it not to describe them as set.